# Design note: an export tool that returns files to Claude

**Context.** Our MCP server, which people add to Claude from the Connectors Directory, gains a tool that exports reports. It returns files through `io.modelcontextprotocol/files`, an experimental MCP extension that may have breaking changes. For each file, the result's `_meta` lists a download target, and Anthropic's servers fetch the file from the target's URL.

**Files in a result.** The tool lists no more than 10 targets, since Claude drops any beyond the tenth. Should we add uploads later, one call is also capped at 10 files, with Claude Code sending up to 8, and a call over the cap doesn't reach the server.

**Credentials setting.** Targets use `"credentials": "omit"`. Claude can fetch a file whole, and this value also lets it fetch pieces or resume an interrupted request, which matters for our largest exports.

**Result size.** The response stays well under 1,000,000 bytes, because Claude can refuse one that doesn't. The bytes stored at a target aren't counted, so a 20 MiB CSV file poses no problem while the result only describes it. The same ceiling governs a response that requests a file from Claude or finishes an upload.

**Target size.** Each URL is held to 8,192 bytes. A target may have 16 headers, whose names run to 128 bytes and whose values run to 4,096 bytes. Exceeding these makes Claude leave that file out of the download. For an upload target, Claude refuses the upload request instead.

**HTTP status.** Every result is sent with status `200`. With a different status, Claude might read the result as an error, or not at all.